**Staying on the old task system in Claude Code**

Dependency tracking was among the new capabilities of the task management system that Claude Code, Anthropic's agentic coding tool, introduced in version 2.1.16. Users who wanted to hold on to the previous system for a while got a way to do so in version 2.1.19. That release added an environment variable which, given the value `false`, temporarily preserved the old behavior. Its name is `CLAUDE_CODE_ENABLE_TASKS`.